**Worked example: a network-only sandbox on macOS with srt**

Suppose a command on a Mac should reach `github.com` and no other host while otherwise working freely. Anthropic Sandbox Runtime (srt), the OS-level sandboxing tool, documents this recipe:

```json
{
  "default": "allow",
  "network": {
    "default": "deny",
    "allowedDomains": ["github.com"],
    "deniedDomains": []
  },
  "filesystem": { "denyRead": [], "allowWrite": [], "denyWrite": ["~/.aws"] }
}
```

The top-level `default` key decides what happens to whatever no part of the configuration names. It is `"deny"` unless changed. The value `"allow"` works on macOS only and requires `network.default: "deny"`, which is the only value that key accepts.

In this mode srt restricts the network and the routes by which a command could get another program to use it: Apple Events, Launch Services, launchd jobs, Mach services, mounts, signals, raw packets, Unix sockets and typing into the terminal. Everything else is allowed. Setting `filesystem.default` to `"deny"` would keep the full sandbox, and a command wrapped with filesystem lists or credential env rules of its own keeps the default profile.

The command's environment also changes. It receives a `TMPDIR` of its own under `/private/tmp`, where it may create Unix sockets and where `tmux` starts a server. srt sets `NODE_USE_ENV_PROXY=1` so that Node's `fetch` goes through the proxy, which requires Node 22.21 or later, or 24.5 or later. On an older Node, `fetch` ignores the proxy and fails.

The README attaches a security warning to this mode: it stops a command from reaching other hosts, but not from writing a file that later runs outside the sandbox, such as a shell startup file.